A support-tool developer, Farid, wants Claude's answers in the main chat pane and its reasoning tucked into a collapsible panel. His first attempt read `.text` on every block and broke on the reasoning ones.

The Python Agent SDK separates the two into different dataclasses. `TextBlock` is the text content block and has a single field, `text: str`. `ThinkingBlock` is the thinking content block, for models with thinking capability, and has two fields, `thinking: str` and `signature: str`. It has no `text` field, which explains the breakage. Checking the class first fixes it:

```python
def route(block):
    if isinstance(block, TextBlock):
        print("chat:", block.text)
    elif isinstance(block, ThinkingBlock):
        print("panel:", block.thinking)
```

Both classes are members of the SDK's `ContentBlock` union, the type that covers all content blocks.